**Q: I've built plenty of TAM slides, but I'm curious what Anthropic's Pitch Agent treats as standard for one. What's on its list?**

The pitch-deck skill's Content Mapping Reference, in the `anthropics/financial-services` repository, lists six typical content areas for a market sizing / TAM (total addressable market) slide: current market size with its year, growth rate as a CAGR (compound annual growth rate) with its period, a future projection with its target year, a source-by-source breakdown table, consensus/summary figures, and key takeaways or insights. Source citations are needed for each data point. The example column headers are:

```
Source | [Base Year] Size | CAGR | [Target Year] Projection
```

The reference describes these as typical requirements, so a template's actual structure should be followed where it varies.